**The `third_party/openshell/` directory in the openshell-policy reference**

In the anthropics/claude-quickstarts repository, the directory `managed-agents/self-hosted-sandboxes/openshell-policy/third_party/openshell/` holds four OpenShell protocol definition files. They are unmodified copies of files in the `proto` directory of NVIDIA OpenShell at tag `v0.1.2`, found at <https://github.com/NVIDIA/OpenShell/tree/v0.1.2/proto>. The Apache License 2.0 covers the four files, and its text is in a `LICENSE` file in the same directory. NVIDIA OpenShell is the sandbox that runs a Claude Managed Agents session's tools in the neighbouring `openshell/` quickstart.